Someone searching a Claude Compliance API local session transcript for instructions will find project-level ones, such as CLAUDE.md files, in a context block with the user role. The text of the request's `system` field will not be there; a marker message only shows that it was set. Extended thinking is always absent, and the definitions in the request's `tools[]` are never rendered as messages. These rules apply to "Retrieve local session messages", `GET /v1/compliance/apps/sessions/local/{local_session_id}/messages`.